**I've got TAM, CAGR and a few projections for one slide. Should I just list the numbers?**

The pitch-deck skill in Anthropic's Pitch Agent plugin, in the anthropics/financial-services repository, suggests an alternative. For key metrics like TAM (total addressable market), CAGR (compound annual growth rate) and projections, its formatting standards say to consider showing the relationships between values rather than listing them statically. Three techniques are named. Visual flow indicators, meaning shapes such as arrows, chevrons and connectors, show progression. Size hierarchy gives primary metrics a larger font and labels a smaller one. Spatial arrangement positions the elements so they show a logical flow. The wording is "consider", so this is a suggestion and not a requirement.